# Troubleshooting scope problems between MCP clients and servers

These entries cover the Model Context Protocol (MCP) authorization specification, version 2026-07-28, for HTTP-based transports. Step-up authorization is the flow in which a client requests a new access token with more scopes (permissions) after a scope-related error such as `insufficient_scope`.

**An operation that used to work fails after step-up.**
Check whether the client requested only the scopes named in the latest challenge. Servers can issue per-operation challenges per RFC 6750 Section 3.1, and these need not list what was granted earlier. The client has to request the union of its previously requested scopes and the challenge's scopes, which preserves the earlier permissions.

**The client re-authorizes in a loop.**
Look for a missing retry limit or a missing record of earlier upgrades. Clients SHOULD have both: a cap on retries, and tracking of scope upgrade attempts, so that one resource and operation pair does not produce the same failure repeatedly.

**The server returns 403 although the token holds a broader scope.**
The fault is probably in the server's check. When a broad scope implies narrower ones, that relationship is a scope hierarchy, and MCP servers MUST take it into account when they judge whether a token suffices for an operation. A token that carries the broader scope already covers the narrower ones it implies.

**It is unclear which scopes to start from.**
While working out the scope set, a client MAY turn to the Scope Selection Strategy in the same specification. It offers guidance on initial scope selection, and consulting it during step-up is allowed but not required.